**Q: I'm writing the setup checklist for our move to Claude Platform on AWS, and I started from my Bedrock notes. What belongs on the list?**

Set the Bedrock notes aside, since Claude Platform on AWS is documented separately from Claude in Amazon Bedrock and has its own SDK client, `AnthropicAWS`. Your checklist should cover five topics:

1. SigV4 auth.
2. Credential precedence, meaning the order that decides which credential applies when several are present.
3. Short-term API keys.
4. The `workspace_id`.
5. Region requirements.

All five, along with the `AnthropicAWS` client for each SDK language, are described at `https://platform.claude.com/docs/en/build-with-claude/claude-platform-on-aws.md`. Take the exact values and rules from that page instead of carrying over what worked with a Bedrock client.